A contractor named Tomasz is writing his first block to list the storage buckets linked to a client's Anthropic organization. He stares at the empty braces, unsure what he must fill in before Terraform will accept it.

Nothing has to go there. The `anthropic_beta_external_storages` data source in the Anthropic Terraform provider (`anthropics/anthropic`, public beta) has no required arguments, so an empty block is valid. It accepts three optional ones. `betas`, a list of strings, adds values to the `anthropic-beta` header. `max_items`, a number, caps how many entries are fetched. `user_profile_ids`, a list of strings, limits the results to External Storage bound to the listed user profiles.

```hcl
data "anthropic_beta_external_storages" "client" {}
```

Tomasz can begin with this form and add any of the three arguments when he needs it.